Priya maintains a tool that sorts incoming repair requests for a property management firm. She rewrote the prompt on Tuesday, tried three requests by hand, and felt it was better. Her manager wants to know whether it really improved and whether the tool is ready for tenants.

What she lacks is an offline evaluation system, or eval: a fixed set of test questions scored the same way on every run. The Claude Cookbook recipe "Building evals" (published March 3, 2024) treats optimizing Claude's accuracy on a task as an empirical science and a process of continuous improvement. It calls a good offline evaluation system critical for both of Priya's questions: whether a prompt change raised a key metric, and whether the model is good enough to launch into production. She should run the old and new prompts through the same eval and compare scores.